**Q: Which clauses get suggested edits in a `/review-contract` run, and what comes with each edit?**

Step 6 of the skill, "Generate Redline Suggestions," covers every deviation classified YELLOW (Negotiate) or RED (Escalate). A redline here is a proposed change to the contract wording. The skill, which belongs to the Legal plugin in Anthropic's knowledge-work-plugins repository, tells Claude to supply four items per deviation:

- **Current language**: a quote of the relevant contract text.
- **Suggested redline**: specific alternative language.
- **Rationale**: a brief explanation suitable for sharing with the counterparty.
- **Priority**: whether the change is a must-have or a nice-to-have in the negotiation.

GREEN (Acceptable) clauses are only noted for awareness, since they need no negotiation.